A developer at a ski-rental shop is wiring up a chat helper that answers questions about boot sizes, and she can't decide what to type in the `model` field now that the shop runs on AWS. Claude in Amazon Bedrock serves the Messages API on the `bedrock-mantle` endpoint, and every Claude model ID there begins with the provider prefix `anthropic.`. Claude Sonnet 5 is written `anthropic.claude-sonnet-5`, and Claude Haiku 4.5 is written `anthropic.claude-haiku-4-5`. The rest of the request body keeps the shape used by the Claude API. In Python:

```python
from anthropic import AnthropicBedrockMantle

client = AnthropicBedrockMantle(aws_region="us-east-1")

message = client.messages.create(
    model="anthropic.claude-haiku-4-5",
    max_tokens=1024,
    messages=[{"role": "user", "content": "What boot size fits a 27 cm foot?"}],
)
```